**The slash command usability checklist (plugin-dev)**

The usability checklist in the plugin-dev command-development testing guide, published in anthropics/claude-plugins-official, has eight items for a Claude Code slash command. The command name should be intuitive and its description clear in `/help`. Arguments should be well-documented, error messages helpful and output formatted readably. Long-running commands should show progress, results should be actionable, and edge cases should have good UX (user experience).